**Publishing a set of Claude Code plugins from a git host**

Suppose you have several Claude Code plugins and want other people to install them after running just one registration command. Put a file listing the plugins and their fetch locations at `.claude-plugin/marketplace.json` inside a directory or repository, then push that directory to a git host. People with access register it once in Claude Code and install from the list. A directory or repository set up this way is what Claude Code calls a plugin marketplace.